**Contribution attributes on `claude_code.plugin_loaded`**

Claude Code's `claude_code.plugin_loaded` OpenTelemetry event, logged per enabled plugin at session start, has six attributes about what a plugin contributes:

- `has_hooks`: whether it contributes hooks, through hook configuration or as a mod.
- `has_mcp`: whether it contributes MCP servers.
- `host_owned_mcp`: `true` when the SDK host manages the plugin's MCP connections and Claude Code skipped reading the plugin's MCP server configuration, `false` otherwise.
- `skill_path_count`, `command_path_count` and `agent_path_count`: how many skill, command and agent directories the plugin declares.